Samuel runs a small bookkeeping practice and uses Claude Code to automate spreadsheets. It installed cleanly, but his paid subscription isn't being recognized, and he has already reinstalled twice with no change.

His symptom concerns the account and not the installation, so the right contact is Anthropic support. The same goes for a login loop or a disabled organization. The steps for reaching support are in the article "How to get support" at https://support.claude.com/en/articles/9015913-how-to-get-support. Other channels suit other cases: unresolved install errors can go to the Claude Code GitHub issues page, and `claude doctor` gives a diagnostic report when `claude --version` works but something else is wrong.